The Claude Code analytics dashboard for Claude for Teams and Claude for Enterprise has four parts. Usage metrics report lines of code accepted, suggestion accept rate, and daily active users and sessions. Contribution metrics, in public beta and dependent on GitHub integration, report PRs and lines of code shipped with Claude Code assistance. A leaderboard ranks top contributors by pull requests or lines of code. Data export downloads contribution data as CSV for custom reporting. Repositories on GitHub Enterprise Server, and organizations with Zero Data Retention or customer-managed encryption keys, get usage metrics only.